**A Claude Code session on Windows with no shell tool**

On a Windows machine that has Git Bash installed, Claude Code can start with neither Bash nor PowerShell available to Claude. It happens when you remove the Bash tool entirely: a `Bash(*)` deny rule, a bare `Bash` deny rule, or the `--disallowedTools Bash` flag takes the PowerShell tool down as well. Interactive sessions on v2.1.305 and later record this only in the debug log, while non-interactive runs with text output report it on stderr as "Denying Bash also turns off the PowerShell tool, so Claude has neither".